**Which Claude Mythos version bills $0.20 for cache reads?**

A rate of $0.20 USD per million prompt cache read tokens, alongside $8 USD per million input tokens and $40 USD per million output tokens, belongs to Claude Mythos 5.2. A spreadsheet that still lists $0.25, $10 and $50 USD holds the Claude Mythos 5.1 prices. Because cache read pricing varies by model, a cost calculator needs a separate cache read figure for each model it covers.